**Q: Just checking something odd. With `hipaa-default` active, a tool that's set to "ask" still runs for a plugin without anyone getting a prompt?**

A: That is right. The `hipaa-default` mod in Claude Code refuses only what its rules cover, and everything else passes untouched. A tool set to ask therefore runs for a mod or a hook with nobody asked. The mod itself shows no card and calls nothing on `$`, the first argument of a hook function written as `($, e, next)`. If one of its hooks fails, that hook's `.catch` takes over, and it refuses and passes the same callers.